The Early Reachability Audit in the Claude Security plugin tells Claude to compare every message type against every state across every configuration. That breadth does not relax the standard of proof, because every claim still needs a recorded trace. Each inventory item, meaning each early-reachable code path the audit lists, must have a trace from a named entry point. Unproven items are excluded from all counts and listed separately.